Ravi leads support operations and wants Claude to follow different rules in the escalations channel than in the rest of the company's Slack. For Claude Tag, which puts Claude in Slack channels, the place for this is **Organization settings > Claude Tag** at `claude.ai/admin-settings/claude-tag`. That admin page controls access, behavior, and restrictions for channels, mostly per workspace and per channel, which matches his channel-by-channel goal.

Whether Ravi can make the change himself depends on his role. Most controls on the page need the Owner role in the Claude organization or, on the Enterprise plan, the **Claude Tag Admin** permission. If his company is on Enterprise, holding that permission lets him work with most of the controls without being an Owner. On another plan, he takes the request to an Owner of the Claude organization.